While planning an upgrade, the maintainer of a code-review bot searches the repository for every place that names the old model. He finds two different strings and suspects that someone wired in two separate models. Both strings are Claude API names for Claude Opus 4.5:

```
claude-opus-4-5-20251101
claude-opus-4-5
```

The first, ending in `20251101`, is the model ID on the Claude API. The shorter `claude-opus-4-5` is the Claude API alias for the same model. A search for the dated string alone would miss calls that use the alias, while a search for `claude-opus-4-5` matches both. Catching them all matters because Claude Opus 4.5 is deprecated and retires on January 22, 2027, with Claude Opus 5.6 as its recommended replacement.